Marta runs IT for an architecture firm whose Claude organization has three administrators. Every Friday she screenshots the settings screens and compares them with last week's, just to spot what a colleague changed.

The Compliance API activity feed replaces those screenshots. `GET /v1/compliance/activities` lists activities for her tenant, and settings changes arrive as activities of type `claude_organization_settings_updated`:

```
GET /v1/compliance/activities?activity_types[]=claude_organization_settings_updated
```

Each such activity holds an `updates` array. In every entry, `type` names the setting that changed, `current_value` normally gives the value right after the change, and `previous_value` gives the value right before it. Both value fields are optional and can be null, so her script has to cope with missing or empty values. A page may contain fewer than `limit` activities while `has_more` is `true`, so she keeps paging until `has_more` is `false`.